**Model deprecations page: the deadline for agent updates**

The Model deprecations page lists the retirement date for a model, and that date is the deadline for anyone running Claude Managed Agents (beta) on it. The service won't switch your agents to a newer model for you. Before the date arrives, deal with everything that uses the model: agents that have it as their model or advisor model (the second model an agent consults), agents listed by other agents, existing sessions, and scheduled deployments. After retirement, these return errors or stop working.